Between rehearsals, a theatre's technician has a short gap to enable uploads for the stage-management agent and wants to know how long the pause must be. On a Docker Compose stack for self-hosted Claude Managed Agents, turning on or changing the file store of the Files API (in preview) requires a restart, and three things come before it:

1. Stop the clients.
2. From a separate terminal, check that no session is `running`.
3. Wait 1 minute longer than `CMA_SANDBOX_MAX_IDLE`. If that variable was never set, wait 2 minutes.

The wait gives idle sandboxes time to save their memory store files. This theatre never set the variable, so its technician waits 2 minutes after the session check and only then restarts the server and the sandbox service.